Several engineers at Noor's startup have generated keys in the Claude Console to reach the company's environments. She runs operations and has been asking around to learn which keys were made and what each one opens.

The Compliance API activity feed keeps that record under a slightly different name. What the Claude Console calls an environment key is an environment access token here, and the `environment_token_minted` activity is written when one is generated.

```
GET /v1/compliance/activities?activity_types[]=environment_token_minted
```

Each activity carries `environment_id`, the tagged ID of the environment that the token grants access to, and `token_id`, the tagged ID of the generated token. `token_name` holds the name given at generation, if there was one. Because the name is optional and can be null, Noor keys her inventory on `token_id` and shows `token_name` only as a label.